A platform engineer knows her company has several hundred skills in use, yet her export stops at exactly 100 rows every time.

She is seeing the default page size of the Claude API's Get Skill Usage endpoint, available on a Claude Enterprise plan with an API key that has the `read:analytics` scope. The `limit` parameter sets results per page, from 1 to 1000, and defaults to 100. To continue past a page, she takes the `next_page` field from the response and sends it back as `page`:

```
GET /v1/organizations/analytics/skills?limit=1000
GET /v1/organizations/analytics/skills?limit=1000&page={next_page}
```

The `page` value is an opaque cursor, not a page number, so her code should pass it along unchanged rather than build or increment it.